**Noticing an early-lifted usage limit in unattended Claude Code runs**

A usage limit is sometimes lifted before the time at which it would reset. For Claude Code running in unattended retry mode (`CLAUDE_CODE_RETRY_WATCHDOG`), version 2.1.305, dated October 20, 2026, introduced a way to pick up on that early change. The variable added for the purpose is `CLAUDE_CODE_RETRY_WATCHDOG_USAGE_LIMIT_RECHECK_MS`.